Someone on a school-timetabling team wrote a helper that reads the Claude API key from the environment and copies it into the client at startup. A reviewer asks whether the helper is needed at all.

It can go. The Anthropic C# SDK's `AnthropicClient` reads its settings from environment variables when it is created with no properties set. The variables are `ANTHROPIC_API_KEY`, `ANTHROPIC_AUTH_TOKEN` and `ANTHROPIC_BASE_URL`:

```csharp
using Anthropic;

AnthropicClient client = new();
```

Manual configuration is available as well, through properties on the client:

```csharp
using Anthropic;

AnthropicClient client = new() { ApiKey = "my-anthropic-api-key" };
```

A third choice is to combine the two, leaving some settings to the environment and setting others in code. Since the timetabling team's key already sits in `ANTHROPIC_API_KEY`, the plain `new()` form replaces their helper.